Two colleagues type the same shortcut into Claude Code. It works for one, and the other, a contractor named Wes, gets a refusal. The wording tells him why a slash command (a command typed with a leading `/`) is unavailable:

- `/<name> needs a Claude subscription` points to the account.
- `/<name> isn't available with <provider>` points to the provider named in the message.
- `/<name> isn't available while <VARIABLE> is set` points to an environment variable, which the message names.
- `Unknown command: /<name>` means Claude Code doesn't recognize the command. A `Did you mean` suggestion may or may not follow.

Wes sees the third form, so his spelling is fine. He looks in his shell profile for the variable that the message names and finds that he set it for a previous client. With the fourth form he would have checked the spelling first.